The `before_script` of the quick-setup job in Claude Code for GitLab CI/CD (currently in beta) prepares the `node:24-alpine3.21` image. It updates the package index, adds git, curl and bash, and runs the Claude Code installer. Its last line extends PATH, because the installer places `claude` in `~/.local/bin`, which isn't on PATH in this image.

```yaml
  before_script:
    - apk update
    - apk add --no-cache git curl bash
    - curl -fsSL https://claude.ai/install.sh | bash
    - export PATH="$HOME/.local/bin:$PATH"
```